**My first Expo app is finished and I have no idea how to get it onto phones through Apple and Google. Does the Expo plugin for Claude have anything for that?**

The skill you want is `eas-app-stores`, part of the Expo plugin in the Claude plugin marketplace. Its listing says it deploys Expo apps to the app stores with EAS, and it is marked as an EAS service (paid). It handles building the app and submitting it to three destinations: the iOS App Store, the Google Play Store and TestFlight. It also covers configuring build and submit profiles in the `eas.json` file. Keep the paid label in mind before planning your release around it.